Claude Code and paid access are both required before an attendee can use the link that points the Claude Security plugin at one of their own repositories. The link covers one repo and accompanies a guided walkthrough of the plugin. Anthropic provides it to people who attend "Cyber at the Frontier, Level 1," a virtual workshop that is itself free.